Marcus administers a Microsoft Entra ID tenant whose Conditional Access policies require a compliant or managed device. He is about to roll out Claude and has to pick a way of logging in that those existing rules will accept.

Among the three in-app Entra ID sign-in flows of Claude Desktop on 3P with Microsoft Foundry, the broker flow is the one that fits. With `inferenceFoundryAuthFlow` set to `broker`, the app signs in through the operating system's native Microsoft identity broker. Because the broker issues the token, sign-in satisfies Conditional Access policies that require a compliant or managed device or token protection.

The device-code flow (the default) and the `browser` flow cannot satisfy those policies on their own. The cost of choosing `broker` is preparation: each device must meet the platform requirements of the OS identity broker, while the other two flows need no per-device preparation.